A task on Claude Fable 5 that finishes correctly but too slowly, or a session that should feel quicker and more interactive, calls for a lower value of the effort parameter. Stepping down is reasonable because this model's lower levels often exceed the `xhigh` results of prior models. Routine work fits `medium` or `low`, while `xhigh` serves workloads where capability counts most. The default and usual starting point is `high`, and both `high` and `xhigh` need a large `max_tokens`.